**Q: My impression is that the Braze connector for Claude reaches well beyond campaigns. Is that right?**

Yes. The Braze connector for Claude provides access to Braze tools across 16 categories, and campaigns are only one of them. Its Claude marketplace listing names seven categories outright: campaigns, canvases, catalogs, events, KPIs, templates, and the media library. It then adds "and more" for the rest, so those seven are a partial list of the 16. Breadth of access is not the same as the ability to change things, though. Write support in the Braze connector is limited to content blocks, email templates, and media library asset uploads.